**Question: How do I add repos to Claude Code Review after the initial setup? Last time a second dialog popped up, and I wasn't sure whether "Done" enabled anything.**

As an Owner or Claude Ship admin, open **Organization settings > Claude Ship** on claude.ai and click **Add** above the **Repositories** table. In the **Add a repository** dialog, select repositories and click the button that adds them. It reads **Add 2 repositories** when two are selected. Your connected GitHub account needs write access to each one.

The second dialog, **Choose what Claude does on these repositories**, follows when these are your organization's first repositories. Leave **Code review** selected, clear **Steward** if you can and don't want PR Steward, then click the button. It reads **Turn on** or **Done**, and Code Review is on afterward either way.